**Is changing the advisor just a one-line config edit?**

*Planning to go from Claude Opus 4.8 to Claude Opus 5.6 in our advisor tool definition (Claude API, beta). Same tool type, so nothing downstream should notice, right?*

```json
{"type": "advisor_20260301", "name": "advisor", "model": "claude-opus-5-6"}
```

Downstream code can notice. Opus 4.8 returns plaintext, so the `advisor_tool_result` block's `content` is an `advisor_result` with `text`. Opus 5.6 returns `advisor_redacted_result`, where the advice sits under `encrypted_content`. Anything that reads `.text` without checking gets nothing back after the swap, and pointing it at `encrypted_content` won't help, because that value can be replayed in later turns but not read.

Branch on the `content` type before you ship, and make the change in new conversations only. Opus 5.6 as advisor also requires data retention; without it the request returns a 400.